Coupler.io is an entry in the Claude plugin marketplace on claude.com. Its listing describes the product in one line: "Connect data from hundreds of data sources and apps to analyze it with Claude." The page offers an "Add to Claude" link, followed by a set of key features and a short list of tools. In the listing's description, Coupler.io connects the data and the analysis takes place with Claude.